**Q: Our org turned off API keys. I ran `/login` in Claude Code three times with my claude.ai account and still get "Your organization has disabled API key authentication". Doesn't the most recent login win?**

No, it doesn't. Claude Code ranks environment variables and the `apiKeyHelper` setting (which points to a script that supplies a key) above the credential saved by `/login`. As long as `ANTHROPIC_API_KEY` is set or `apiKeyHelper` is configured, Claude Code keeps sending that key, and the API keeps rejecting it because your admin disabled API key authentication. Repeating `/login` by itself changes nothing in that state. Remove whichever source the error message names first, and then sign in. This message appears on Claude Code v2.1.169 or later.